An engagement lead at an accounting practice is deciding how to divide client presentation work between her staff and an AI tool. She asks what people should still do, and who checks the result. PwC's approach appears in Anthropic's December 16, 2026 post "Advancing Claude for Microsoft 365."

Sanjay Subramanian, Anthropic Alliance Leader and Principal at PwC US, said that PwC teams were using Claude for PowerPoint, Anthropic's add-in, within the Microsoft 365 tools they already rely on every day. He described it as raising the bar on how the firm turns complex analysis into clear, compelling stories for clients. PwC's people, he said, focus their effort where clients see significant value: "testing the thinking, sharpening the insight and shaping the recommendation." On checking, he was specific: "Every deliverable still gets human review before it reaches a client."